**Q: Did Claude do anything measurable for Impel's support team, or was it all sales training?**

Support saw a measurable change. Impel builds vertical (industry-specific) AI solutions for automotive dealers and OEMs, the vehicle manufacturers. According to Anthropic's customer story about Impel, its support reps handle 20% more cases with the help of triage agents built on Claude. These agents do two jobs: they read each open case against the history of that customer's account, and they draft resolution notes. The support result is separate from Impel's dealer roleplay agent, the training tool that lets customer-facing reps practice hard dealer conversations in advance.